A Claude plugin's skills, the instructions Claude follows when a task matches, load whether or not you connect any of the plugin's connectors. Loading is separate from access, though. A skill that uses a connector's service can't reach that service until the connector shows **Connected** on the plugin's page. Connect the connector first whenever a skill or command relies on it.